**Connectors and plugins in Claude for Government**

Claude for Government gives agency administrators two ways to extend what members can do. A *connector* lets Claude reach another service, such as Microsoft 365 or a system that the agency runs itself. A *plugin* packages skills and commands for Claude Desktop.

Limits apply to what Claude does through a connector. With Microsoft 365, each member links the service in Claude Desktop using their own work account, and Claude can reach only what that member is already able to open. With a custom connector, the administrator has two controls. **Apply to** names the products that receive the connector, for example Claude Desktop only. **Tool policy** is where the administrator switches off any tool that the agency does not want. A tool that is left on is allowed, but members are still asked before Claude uses it.

A plugin arrives as a file. The administrator selects **Add plugins** on the Plugins card and drops the file there. After checking the preview, the administrator chooses how members get the plugin and adds it.

Neither kind of extension needs a deployment step on members' devices. Claude Desktop picks up a new connector or plugin the next time it checks for changes, which it does at launch and while it runs.

| | Connector | Plugin |
|---|---|---|
| Purpose | Reaches another service | Packages skills and commands for Claude Desktop |
| Added with | Microsoft 365 under Integrations on Config, or Add connector on the Connectors card | Add plugins on the Plugins card |
| Pushed to devices | No | No |